A gardening-advice app is opening a direct account with Anthropic after a year on Google Cloud. Filling in the budget, the developer carries over a row labeled "multi-region surcharge" and wonders which endpoint type to pick.

That row doesn't transfer. The first-party Claude API, the one Anthropic serves directly, is global by default. Regional and multi-region endpoints, with their 10 percent premium over global endpoints, belong to the partner-operated platforms Amazon Bedrock and Claude Models on Google Cloud (Google managed), starting with Claude Sonnet 4.5, Claude Haiku 4.5, and Claude Opus 4.5.

The Claude API has separate data residency options with their own pricing. For Claude 4.6 and later models, specifying US-only inference through the `inference_geo` parameter (`inference_geo: "us"`) applies a 1.1x multiplier to all token pricing categories. The gardening app can keep the global default and delete the row.